Amazon Bedrock has two model IDs for Claude Opus 4.8, and neither matches the plain `claude-opus-4-8` of the Claude API. The platform listed as Amazon Bedrock uses `anthropic.claude-opus-4-8`. The platform listed as Amazon Bedrock (bedrock-runtime) uses `global.anthropic.claude-opus-4-8`, which is the first Bedrock ID with `global.` placed in front of it.